**Requirement level of MCP authorization**

Authorization in the Model Context Protocol (MCP), which lets clients call restricted servers for resource owners, carries the requirement level OPTIONAL in specification version 2026-07-28. An MCP implementation can therefore leave it out. An implementation that does support authorization and uses an HTTP-based transport SHOULD conform to the MCP authorization specification. That recommendation covers HTTP-based transports only, because STDIO and alternative transports have separate rules.